# Pull request description: move the Go invoice reader from Claude Opus 4.5 to Claude Fable 5.2

**Summary.** This service sends scanned invoices to the Claude Messages API through the Go SDK and gets JSON back. Starting from Claude Opus 4.5 means that the steps for "4.5 or earlier" and "4.6 or earlier" both apply to it.

**Changes**

- *JSON output.* The old `output_format` setting becomes `output_config.format`, which Go and C# spell `OutputConfig.Format`. Our Java and PHP services would write `outputConfig.format`, and Ruby `output_config.format_`. Reviewers should know the exception: in an organization with customer-managed encryption keys, neither setting is sent and the application validates the JSON itself.
- *Prefill.* We used to begin the assistant's turn ourselves to steer the reply. That prefill is gone, and the same guidance now lives in the system prompt.
- *Tool input.* The hand-written parser for tool arguments is replaced with a standard JSON parser.
- *Sampling and thinking.* `temperature`, `top_p` and `top_k` are deleted. So is `thinking: {type: "enabled", budget_tokens: N}`, which Claude Fable 5.2 rejects with a 400 error. An effort level takes over from the fixed budget.
- *Token limits.* Identical text can take more tokens on Claude Fable 5.2 than on Claude Opus 4.6 or earlier. We recounted the prompts, then revisited `MaxTokens` (`maxTokens` in Java and PHP, `max_tokens` on the API) and the compaction trigger.
- *Images.* Scans come with higher resolution and a higher token cost on Claude Fable 5.2. The budget reflects that, and the helper that rescales coordinates has been updated.

**Scope.** The steps for "4.7 or earlier" and the changes from Claude Opus 4.8 follow in a second pull request.